**`curl -d` and Google Cloud identities in Claude Tag**

A `curl -d` command labels its `POST` as a form when no other `Content-Type` is set, and Claude Tag refuses such a request if the Google Cloud identity has **Block requests that mint new credentials** selected. Have Claude resend the body as JSON with `Content-Type: application/json`, or declare whatever content type the body really has. The error that identifies this case is HTTP 403 with a reason starting "request blocked: this credential has restrict_credential_minting set, so a POST with a form body is refused".